**Serving a refused customer at your own cost**

An app can keep serving a customer after the Claude API declines to bill that customer's linked organization, as long as the app's owner covers the cost. Under the Claude Platform OAuth linked billing beta, this works unless Anthropic has limited your organization to billing customers, in which case paying for requests yourself isn't possible. Send the request again with your operator service account as the credential, leaving customer access tokens out. In its `billing_policy`, which requires the `user-profiles-billing-2026-10-01` beta header, set `bill_to: "self"`.